`event.message.model`, read from `message_start` in the Python SDK, is not always the model named in the request. This applies to Claude API streams with server-side fallback, the beta feature (header `server-side-fallback-2026-07-01`) that retries a refused request on a second model, called the fallback model. The field can hold either name. It already holds the fallback model in two cases: when the refusal came before any output, and when sticky routing applies. Code that tracks the answering model should therefore initialize from this field.

```python
case "message_start":
    model = event.message.model
```